**Adding agent identity where a server already has a credential**

A developer may add a credential for an agent's own identity and find that an existing vault entry already targets that MCP server. Claude Managed Agents settles the overlap with its standard MCP credential rules, whether the two entries share a vault or live in different vaults referenced at session creation. What the developer knows about other MCP credentials carries over to `wag` credentials, the type for workload authorization grants (beta).